Renaming an admin API key, or switching it between active and inactive, leaves a before-and-after record in the Claude Compliance API activity feed at `GET /v1/compliance/activities`. The value just before the change sits in `previous_value` and the value just after it in `current_value`, both strings. A `type` of `"name"`, `"status"` or `"unspecified"` says which key field changed. These three fields form one entry of an optional `updates` array, and `admin_api_key_id` identifies the key concerned. The activity type to request is `admin_api_key_updated`.

```
GET /v1/compliance/activities?activity_types[]=admin_api_key_updated
```